A long turn involving web search or another Anthropic-run server tool does not always finish in one Claude API response. The agentic loop that executes those calls on the server side may be paused partway, and the application gets back what exists so far. To resume, send that response unmodified in a follow-up request, and Claude carries on with the same turn. The signal for this state is a `stop_reason` of `"pause_turn"`.